**`AnthropicMultiModal.complete`**

The `complete` method of LlamaIndex's `AnthropicMultiModal` class sends a text prompt and images to Claude in one call. In the Claude Cookbook notebook "Multi-modal" (March 2024, Python), it receives two keyword arguments: `prompt`, the instruction, and `image_documents`, the images already loaded with LlamaIndex. The notebook then prints the returned response. Here `anthropic_mm_llm` is the instance created with `AnthropicMultiModal(max_tokens=300)`.

```python
response = anthropic_mm_llm.complete(
    prompt="Describe the images as an alternative text",
    image_documents=image_documents,
)
print(response)
```